**Which model gets the next message after a refusal?**

A conversation on the Claude API can change models midway: the requested model declines a request, and another model supplies the reply. The developer then has to decide where the next turn goes, and the guidance is to keep it with whichever model gave the answer. Suppose Claude Opus 5 declines and `claude-opus-4-8` responds; subsequent turns continue on `claude-opus-4-8`. The model that takes over a refused request in this way is called the fallback model.